**Q: What is the Grasshopper Bank thing in the Claude marketplace?**

Grasshopper Bank is a connector listed in the Claude marketplace on claude.com, where it carries the tagline "Query and analyze your financial data." Technically it is an MCP server, the component that links Claude to your banking data. Once that link is in place, Claude has AI-powered access to account information, transactions and other insights from your banking data. The listing says the server was built for Grasshopper Bank customers, and the page has an "Add to Claude" button for adding it.